A developer built a market-research agent on Managed Agents and attached a logging function to the SDK client, hoping for one log line per model call while the agent works. The log shows only a few requests, all of them made by the developer's own code.

That result matches the scope of SDK middleware, the Anthropic SDK hook that runs your code before the HTTP client sends a request and after it receives the response. With Managed Agents, middleware runs on the calls that your SDK client makes to the Managed Agents API. The model calls that the agent makes inside its loop are not visible to it.

The developer can use middleware to log, time, or annotate the application's Managed Agents API calls, but not to observe the agent's model calls. This support is in beta on the Claude API, Claude Platform on AWS, and Claude Models on Google Cloud (Anthropic managed).